The `ic-memo` command, part of the private-equity plugin in Anthropic's anthropics/financial-services repository, directs Claude to load a skill of the same name and then write a structured investment committee (IC) memo. The memo is to bring together three kinds of material: due diligence findings, financial analysis, and deal terms. The command's instruction reads:

```
Load the `ic-memo` skill and draft a structured IC memo synthesizing due diligence findings, financial analysis, and deal terms.
```